**Can I list the primary model as its own fallback, to get a second try?**

*I figured a refused Claude API request might pass on a repeat run.*

No. In the server-side fallback beta, every `fallbacks` entry has to name one of the requested model's permitted fallback models, and an entry naming the requested model itself is refused with a 400 `invalid_request_error`:

```text
'{entry}' is not a valid fallback target for '{model}'. See this model's `allowed_fallback_models` on GET /v1/models/{model}.
```

Two other mistakes produce the same message: naming a model outside the permitted list, and naming a model that you can't access. Call `GET /v1/models/{model}` with the `server-side-fallback-2026-07-01` beta, read `allowed_fallback_models`, and choose your entries from there.